A preview of where a Glean search hit matched should be read from `text` in its `snippets` array; the sibling field `snippet` is deprecated and can carry highlight markers. Linking to the original uses `url`, the permalink in the source system. Submitting feedback later requires saving that hit's own `trackingToken`. The remaining fields are `title` and the nested `document`.

```bash
jq '[.results[] | {title, url, trackingToken, preview: [.snippets[].text]}]'
```

The enterprise-search skill in anthropics/claude-tag-plugins documents the object holding these fields under the name SearchResult.